A journal referee who distrusts machine-written arguments asks a colleague what the final checker was actually told to look for, and whether the draft could have been altered on its way there.

In the math-proof plugin's siege skill, the select judge normally writes `DIR/r3_verify.md` in the run directory DIR. If that file is missing afterwards, the skill has it built in the shell, without retyping anything. The file joins this instruction, a blank line, the line "## The draft proof", another blank line, and `DIR/proof.md`:

```
The document below is a draft proof. Check the argument step by step: for every inequality, interchange, cited result, and 'it follows that', ask whether it actually follows as written. List every error or gap in order of severity, and say explicitly whether the main claim is proved.
```

A worker then answers that query in the commit wave.